**`tool_result` as the only channel for untrusted file text**

`tool_result`, the block that returns a tool's output to Claude, is the sole place for text the user wouldn't expect Claude to trust. Stored memory can fall in this group, as can an `AGENTS.md` or `CLAUDE.md` that other people can edit. The rule covers the very first version sent, and it exists because of indirect prompt injection. In the Claude API, such text stays out of system messages and out of user message text, and new conversations don't place it in `system`.